**Q: What is the policy-monitor skill in claude-for-legal actually for?**

It exists to keep a company's privacy policy current with what the company really does. The skill is part of the privacy-legal plugin, titled Privacy Counsel Plugin, in Anthropic's GitHub repository anthropics/claude-for-legal.

It has two modes. The first is a weekly sweep that goes through saved privacy impact assessments (PIAs), data processing agreement (DPA) reviews and triage results to find policy drift, meaning places where the policy has fallen out of step with practice. The second is a direct query, in which you describe a proposed new practice and ask what it means for the policy. As with all of the plugin's output, the result is a draft for attorney review and not a legal conclusion.